Balancing what a Claude API request costs against the quality of its result is the job of the effort parameter. A developer chooses among its levels, keeping in mind that the choice interacts with the model's thinking. If a conversation's needs shift after it has started, two different methods exist for changing the effort partway through, and Anthropic's effort documentation covers both.